**Seeing the exact wording Claude has stored**

Claude keeps referring to Sam's job as if he still led the sales team, though he moved to product management. Sam wants to read the stored text itself rather than guess from Claude's replies.

Claude's memory can be viewed exactly as Claude sees it. In the new memory experience, Sam goes to **Settings > Your Claude** and selects "Manage" next to **Your memory**, or opens **Settings > Memory** in the older Settings layout. Alternatively, he can ask directly in a chat:

```
Write out your memories of me verbatim, exactly as they appear in your memory.
```

To correct the outdated role, he can use the "Tell Claude what to change or remove" box in those memory settings. A small number of Team and Enterprise organizations still use the legacy memory experience instead.